**`CLAUDE_CODE_MAX_TURNS` (Claude Code environment variable)**

`CLAUDE_CODE_MAX_TURNS` caps the number of agentic turns in Claude Code when no explicit limit is passed. It is equivalent to passing the `--max-turns` flag, and the flag takes precedence when both are set. The value must be a positive integer. Anything else is rejected at startup with an error and is not treated as "no cap".

```bash
export CLAUDE_CODE_MAX_TURNS="10"
```